A developer who reads a TypeScript SDK call for creating a Claude Managed Agents environment may notice that it names no beta, even though the method lives under `client.beta`:

```ts
const env = await client.beta.environments.create({
  name: "my_env",
  config: { type: "cloud", networking: { type: "limited" } },
});
```

Nothing is missing from that request. For environment creation, the SDK supplies the beta on the caller's behalf, and the value it attaches is `managed-agents-2026-04-01`.